**`configRecheckIntervalMinutes` and `relaunchEnforcementHours` during credential rotation**

`configRecheckIntervalMinutes` sets how often running Claude Desktop apps check the organization's bootstrap server (its HTTPS configuration endpoint) for a new response, and `relaunchEnforcementHours` sets how long a user can keep working before a required restart. When rotating an inference credential, allow running devices at least the sum of the two. The defaults are 10 minutes and 24 hours, so about a day. Claude Desktop 20.12914.0 or later can also hold the relaunch for unfinished work or a locked keychain, so keep the previous credential valid for about three days.